The head of a help desk wants a Monday summary: which conference rooms are misbehaving, how satisfied people are with Zoom calls, and which app versions are in use. Her developer needs a permission that covers an overview like this.

`dashboard_home:read:admin` fits. It is a Zoom classic OAuth scope, a named app permission, described as "View overview of usage statistics for Meetings and Zoom Rooms". The classic-scopes reference in the partner-built Zoom plugin for Claude (anthropics/knowledge-work-plugins) associates seven APIs with it:

- Get issues of Zoom Rooms
- Get top 25 Zoom Rooms with issues
- List client meeting satisfaction
- List Zoom meetings client feedback
- Get zoom meetings client feedback
- Get meeting quality scores
- List the client versions

The first two cover the rooms, the satisfaction, feedback and quality calls cover people's experience, and the last supplies the versions.